Sofia, who supports developer tooling at a games studio, has just deployed the Claude apps gateway and needs an address to hand out. She considers sharing the long name that AWS generated for the load balancer.

That name won't do. With the gateway's AWS Terraform module (`examples/gateway/aws/terraform` in anthropics/claude-code), the Application Load Balancer's own `*.elb.amazonaws.com` name can't carry her ACM certificate, so she needs a name of her own.

After the apply, she gives developers a privately resolvable hostname. She reads two outputs:

```bash
terraform output alb_dns_name
terraform output alb_zone_id
```

Then, in a Route 53 private hosted zone, she creates an alias from the host in `public_url` to the ALB, using those two values. The `public_url` setting lives in `gateway.yaml`, the gateway's configuration file, and holds the internal hostname chosen up front.